A nonprofit's grants officer has been saving her twelve-page annual report one page at a time and stitching the pieces together. For a project moved from standalone Claude Design to Claude, the Export menu does this in one step: "All pages (.pdf)" or "All pages (.png)" exports every page in one file. She keeps the tab on screen until it finishes. An HTML export includes only the page she has open, and "Entire project (.zip)" gets every file.

Her donor thank-you animation exports separately. On the animation page, she clicks the download icon and chooses "Video (.mp4)." That export pauses while the tab is in the background, so she leaves it in front. If her browser can't export video, she tries Chrome on a computer.